**Oops. Our Owner revoked a certificate authority on a Claude Enterprise MCP tunnel and another team's tool calls broke right away. Is that permanent?**

It's recoverable. Revoking a certificate authority (CA) makes requests fail immediately on every install that still uses it, which matches what that team is seeing. The failures last until one of two things happens: an Owner adds the CA again, or the CA is replaced. Before the next revocation in a domain or ID cleanup, compare CA fingerprints across the installs on the wrong tunnel (the one used by mistake), stopped installs included. Keep any CA that one of them still uses, and revoke a CA only on the wrong tunnel.